**Bringing deal context and team documents into a Claude comparison**

For a competitor comparison that reflects what actually closes, Claude Cowork can draw on win/loss notes and deal context through the optional HubSpot connector. When the positioning doc, messaging framework and previous comparison deck live in cloud storage, the Google Drive connector gives Claude those files. A question raised in a #competitive channel, and the answer that returns there, calls for the Slack connector. Each tool needs its own connector, and permissions and access stay under your control.